Step 3 of the close-month skill in Anthropic's small-business plugin runs report-builder to package and deliver the close. It takes the profit-and-loss (P&L) narrative and packet from Step 1 and the forecast from Step 2. It outputs a merged close packet, with the chat summary first and then the workbook. The report definition is saved so that next month's close publishes the same pack without being described again.